# Side by side: two empty turns that need different fixes

An agent built on the Claude Messages API with `claude-opus-5-6` can receive a response with `stop_reason: "end_turn"` (natural completion) and nothing in `content`. Such a response is exactly 2–3 tokens. It typically occurs when Claude has concluded that the assistant turn is finished, most notably after tool results. What to do next depends on whether an async tool call is outstanding.

## Case A: nothing is running

Sending the same completed response back is a common cause of the problem and doesn't cure it, because Claude has already judged the work done. Repair the history first by removing text blocks placed immediately after tool results. If empty responses persist, add a continuation prompt as a fresh user message. This Python helper shows that last-resort step:

```python
def handle_empty_response(client, messages):
    response = client.messages.create(
        model="claude-opus-5-6", max_tokens=1024, messages=messages
    )

    if response.stop_reason == "end_turn" and not response.content:
        messages.append({"role": "user", "content": "Please continue"})

        response = client.messages.create(
            model="claude-opus-5-6", max_tokens=1024, messages=messages
        )

    return response
```

## Case B: an async tool call is unfinished

With async tools, the application may have answered a tool call with `status: "running"`, and Claude can end its turn before that call finishes. An `end_turn` here doesn't show that all work is complete, so the application sends the call's result once it is ready. The helper above is the wrong tool when the response is empty and the call is still running: leave out "Please continue" and follow the procedure that async tools define for empty responses.

Before invoking the helper, check whether any call answered with `status: "running"` still lacks its result.